Installing the Anthropic PHP SDK and Guzzle is not the whole setup for every cloud platform. A project that calls Claude on Google Vertex AI through `Vertex\Client` has one more dependency, and so does a project whose Amazon Bedrock `MantleClient` takes AWS credentials from the environment. For Vertex AI the missing piece is `google/auth`; for Bedrock it is `aws/aws-sdk-php`.

```bash
composer require "anthropic-ai/sdk" "guzzlehttp/guzzle"
composer require google/auth        # for Vertex\Client
composer require aws/aws-sdk-php    # for MantleClient
```